After checking the cases, harness, metrics and grader of a Claude API eval, an auditor may have no problems to list and may feel pressure to come up with one. No such obligation exists. Concerns should not be invented, and the report can state plainly that the eval passed. "Nothing is wrong" is one of the legitimate results of an eval audit.